"The site reliability agent" is a February 2026 Claude Cookbook recipe by Ben Lehrburger and Isabella He, tagged Claude Agent SDK and Agent Patterns. It builds an incident response agent on the Claude Agent SDK. The agent has read-write MCP (Model Context Protocol) tools and uses them for three jobs: autonomous diagnosis, remediation, and post-mortem documentation.